Three troubleshooting questions about Claude API logins share one answer in the `ant` CLI. Which credential source and profile is in effect? When does the OAuth token reach its `expires` time? Which folder, labeled `Config dir`, holds the profiles? All of it appears when you run:

```sh
ant auth status
```

Don't branch a script on the exit code to decide whether authentication is healthy, because the command is purely a status report.